**Questions and answers for everyday users of Claude Code 2.1.323**

*What is Code Mode?*
Code Mode is an experimental feature, added in Claude Code 2.1.323, in which Claude calls its tools by writing JavaScript.

*Is it on after updating?*
It is opt-in. Instructions for turning it on are at https://code.claude.com/docs/en/code-mode, and the same page explains how to turn it off for an organization.

*Why am I asked before a security review starts?*
Version 2.1.323 changed `/security-review` to ask before Claude runs it.

*A skill's git command stopped and is waiting. What happened?*
Skills can contain inline git commands. Since 2.1.323, those commands stop in bare-repository worktrees and similar folders until you allow them. This applies outside auto mode and bypass mode.

*What appears when a model needs usage credits that I can't currently use?*
When the credits are turned off or used up, Claude Code 2.1.323 shows an options menu with three choices: stop, switch to usage credits, or upgrade.

*Can a Word document be uploaded as an artifact asset?*
Yes. The release added `.docx` support to asset uploads made with the Artifact tool.

*Which of these changes ask me to decide something?*
Three do so during a session: the question before `/security-review`, the pause on skills' inline git commands, and the usage credits menu. Code Mode involves a decision made beforehand, by the user who opts in or by the organization that turns it off. The `.docx` change widens the file types the Artifact tool accepts for uploads.